**If I drop from Claude Sonnet 5.5 to Claude Haiku 5.5 to save money, will I have to chunk my documents smaller?**

Context size won't force you to. Claude Haiku 5.5 has the same 1M-token context window and 128K-token synchronous max output as Claude Sonnet 5.5, and so do Claude Sonnet 5.6, Claude Opus 5.6, and Claude Fable 5.2. What varies is the base price per million tokens:

| Model | Input / output |
| :--- | :--- |
| Claude Haiku 5.5 | From $0.10 / $0.50 |
| Claude Sonnet 5.5 | $2 / $10 |
| Claude Sonnet 5.6 | $2 / $10 |
| Claude Opus 5.6 | $4 / $20 |
| Claude Fable 5.2 | $8 / $40 |

The Claude Haiku 5.5 figure is a starting price.